Linked billing is the Claude Platform feature that bills a user profile's requests to the end customer's own Claude organization. A user profile is the record you create for each end customer, identified by an opaque `uprof_` ID. On the Claude API, you attribute a request to that customer by sending the ID in the `anthropic-user-profile-id` header.